**Q: A user types "actually, skip the Berlin office" while the agent's search tool is still running. My app holds that message until the tool returns. Is holding it required?**

Not if the Claude Managed Agents session was created with async tools. In that case the agent can keep working and answer messages while calls run, so send the text immediately, open calls or not. In Python:

```python
client.beta.sessions.events.send(session.id, events=[message_event])
```

`message_event` stands for the event carrying what the user typed. Read that input outside the loop that consumes the event stream; otherwise waiting for the keyboard stops the stream reading. Async tools can be set only when the session is created, and without them the agent does nothing else until its tool calls have results.